**Who built Anthropic's GRC agents**

Anthropic's Governance, Risk, and Compliance (GRC) agents were built by non-engineers, using Claude Code, on an internal platform for hosting business apps. Deputy CISO Jason Clinton reports this in his CISO guide to agentic AI under the lesson "Understand who built them and why." He argues that people route around security because the sanctioned path is slow, and that this is the origin of most shadow adoption, meaning agent use that security was never told about. In his view, a compliance analyst who can build a needed tool where security can see it isn't shadow adoption.